**Troubleshooting: "I can't see the old text of a memory" (Managed Agents memory stores, Python SDK)**

*Applies to Claude Managed Agents memory stores, a public beta feature for text files (memories) that persist across sessions.*

**Symptom 1: `memories.retrieve` keeps returning the newest content.**
That is its defined behavior: it always returns the memory's current head. Past states are stored as memory versions, the `memver_...` snapshots written on each change, and they have their own endpoints. Start by listing the versions of the memory in question:

```python
for v in client.beta.memory_stores.memory_versions.list(store.id, memory_id=mem.id):
    print(f"{v.id}: {v.operation}")
```

The results are paginated and arrive newest-first, so older entries appear later in the loop.

**Symptom 2: the listed versions have no text.**
The version list is metadata-only unless you ask for more. Add `view="full"` to have `content` included in each item:

```python
for v in client.beta.memory_stores.memory_versions.list(
    store.id, memory_id=mem.id, view="full"
):
    print(v.id, v.content)
```

If only one snapshot matters, fetch it by its version ID instead:

```python
version = client.beta.memory_stores.memory_versions.retrieve(
    version_id, memory_store_id=store.id
)
print(version.content)
```

**Symptom 3: one version has no content even when retrieved directly.**
Check whether it has `redacted_at` and `redacted_by`. A version records these two fields after redaction, the operation that clears `content`, `content_sha256`, `content_size_bytes` and `path` while leaving the actor and timestamps in place.

**Symptom 4: the list is too long to search.**
Narrow it with the supported filters: `memory_id`, `operation`, `session_id`, `api_key_id`, and the time bounds `created_at_gte` and `created_at_lte`.